**Some of our services run Java 11, others Java 21. Which executor should each pass for blocking async callbacks in the Anthropic Java SDK?**

Choose by Java version. The setting is `completionExecutor`, a builder method in the latest version of the SDK that sets where callbacks chained with methods like `thenApply` run. On Java 21 or later, virtual threads are available, so pass `Executors.newVirtualThreadPerTaskExecutor()`. The Java 11 services can't use virtual threads and should use a cached pool:

```java
AnthropicClientAsync client = AnthropicOkHttpClientAsync.builder()
    .fromEnv()
    .completionExecutor(Executors.newCachedThreadPool())
    .build();
```

Closing the client shuts down an `ExecutorService` passed this way, so create one for the client alone.